A company bringing its customers onto Enterprise Frontier Safeguards (EFS) on Claude Platform doesn't have to pick one special workspace to authenticate its user profile and eligibility list requests. As long as the credential is for some workspace inside the organization where customer traffic runs, these requests work. Together, the user profile and eligibility list requests that bring a customer on board are known as onboarding calls.